**Our cluster denies all egress by default. Beyond the tunnel pods, does anything else in the MCP tunnel Helm chart need network rules?**

Yes. The chart for the Claude Enterprise MCP tunnel stack has other pods, and under default-deny egress you write their rules yourself. Select them by the `app.kubernetes.io/component` label.

Pods labeled `setup` must be able to reach three things: DNS, the Kubernetes API server, and either `api.anthropic.com` on port 443 or your forward proxy.

Pods labeled `cert-renew` need less: allow them DNS and the Kubernetes API server.

These rules come in addition to the chart's egress policy for the tunnel pods, which `networkPolicy.egress.enabled: true` turns on.